Prototype, core integration, reliability, and launch are the four phases that Claude is told to use when it lays out how a Zoom integration will be built. The work is sequenced in stages that begin with a prototype and finish at launch. The instruction comes from the plan-zoom-integration skill, which ships in the partner-built Zoom plugin in Anthropic's knowledge-work-plugins repository on GitHub.